**Which version to expect when parsing batch output**

When one service submits Claude Message Batches and another reads the `.jsonl` results afterward, the reader's author needs to know which version of the Claude API those results follow. The answer lies with the submitting service. Check the request it sent to create the batch, because batch results in the Message Batches API take on that request's API version.